Before using a reply from the Claude API, an application often needs to learn why generation ended. The reply might be complete (`end_turn`), cut off at the output limit (`max_tokens`), halted by a custom stop sequence (`stop_sequence`), waiting on a tool call (`tool_use`), paused and resumable (`pause_turn`), declined for safety reasons (`refusal`), or never matched to the developer's schema (`schema_enforcement_failed`). All seven outcomes are reported in one place in the Messages response, the field named `stop_reason`, which TypeScript code reads as `response.stop_reason`.